Enterprise Frontier Safeguards and zero data retention (ZDR) change how an AWS account is linked to Anthropic. A platform sending user profile IDs (end customer identifiers) to Claude on Amazon Bedrock normally starts the link under **Linked accounts** in Anthropic's Verification Portal. If it wants either Enterprise Frontier Safeguards or ZDR for that AWS account, it should always start the link from AWS instead and ask its Anthropic account team how to do so.